A trial lawyer with almost no programming experience keeps getting generic drafts from an AI assistant and suspects she is not giving it enough of the case. She wonders how someone in her position got better work out of it.

A user quoted on Anthropic's Claude for legal teams page said they built a litigation platform on Claude with virtually no coding background because they needed it for a real trial. The breakthrough, they said, was "treating Claude like a member of the case team." That meant onboarding it with chronology, key excerpts and themes, "the way you'd onboard a partner joining mid-case." The user said the work product was "far beyond what I would've done on my own — probably ever."